Rosa translates menus for a restaurant group. Last week a client emailed her an invitation to a Claude artifact, a piece of content the client had made in Claude and shared with her. She accepted it, read it, closed the tab, and now wants to check one line again.

She has two ways back. The first is the invitation email from Claude: opening its link again takes her to the artifact. The second is a bookmark: once the artifact is open, she can bookmark it and use that on later visits. She doesn't need a fresh invitation, because accepted invitations don't expire. Her access can still end, for example if the client removes her or deletes the artifact, since deleting it takes access away from everyone who was invited.